To see how an organization's members are progressing through Claude Academy courses, a developer can ask the Claude API for the members' enrollment records, known as Academy Enrollments. The request that returns them is a GET to this path:

```
GET /v1/organizations/academy/enrollments
```

Anthropic's API reference names this operation List Academy Enrollments and places it among the beta organization endpoints.